**Q: Isn't programmatic tool calling just a new label for parallel tool use?**

They are separate Claude Platform features, though both help when a task involves many tool calls.

Parallel tool use means that Claude can call several tools in one response, such as asking for a stock price, an exchange rate and a headline together.

Programmatic tool calling changes where the calls originate. Claude calls your tools from code running in the code execution container, instead of using one model round trip for each call.

The first groups several calls into a single response from the model. The second moves the calling into code, which avoids going back through the model every time a tool is needed.